**Reading a `claude.googleapis.com` request URL**

A request URL on the host `claude.googleapis.com` belongs to Claude Models on Google Cloud (Anthropic managed). Its path names the Google Cloud project, then the location, then the workspace, and the base URL ends in `invoke`:

```text
https://claude.googleapis.com/v1/projects/{project}/locations/global/workspaces/{workspace}/invoke
```

Python developers don't need to assemble this address themselves. Given the project, location and workspace ID, the Anthropic SDK's `AnthropicGoogleCloud` client constructs it.